**Which current Claude models have knowledge that reliably reaches September 2026?**

*Also, what does "reliable" cutoff even mean? Is it different from the training cutoff on Claude Haiku 5.5?*

The reliable knowledge cutoff is the date through which a model's knowledge is most extensive and reliable. Claude Opus 5.6 and Claude Sonnet 5.6 have a reliable knowledge cutoff of October 2026, so September 2026 falls inside their range. Claude Haiku 5.5 and Claude Fable 5.2 both have a reliable knowledge cutoff of June 2026, which is before the month you care about.

The training data cutoff is listed as a separate value, but for Claude Haiku 5.5 the two coincide: its training data cutoff is June 2026 as well.